In the Claude Console's session viewer for Claude Managed Agents (beta), **Tools** is one of five Inspector tabs. It shows the tools that the session's agents are configured with, together with call counts, failures and median duration. The failure figures matter for debugging, since a failed tool call often explains why an agent behaved unexpectedly. Select a tool to list its calls, then jump to one in the transcript to review its input and result. Only Developers and Admins can open the viewer.